Manual removal of nonstandard keywords is needed in two situations with Claude structured outputs: when the schema belongs to a strict tool, and when it is sent raw. A raw fragment such as

```json
{ "type": "string", "x-order": 1 }
```

has to become

```json
{ "type": "string" }
```

because the extra keyword is kept as written and draws a 400 error. The Python and TypeScript helpers for JSON outputs do this work for you by moving such keywords into `description`. Rules can vary on Claude 5.5 and earlier models.